The line `CMA_SANDBOX_WORKSPACE_KEEP=0` turns off idle cleanup in a Docker Compose deployment of self-hosted Claude Managed Agents. Idle cleanup deletes a session's `/workspace` files after an idle period, and its default limit is 7 days. Because of that default, a rollback adds the line to any `.env`, old or new, that doesn't already contain the variable:

```bash
CMA_SANDBOX_WORKSPACE_KEEP=0
```

A release that has no idle cleanup handles the setting safely.